A reporting job that sends `GET` calls as fast as it can to the beta Claude Tag API, which only Claude Enterprise organizations have, can make a burst of 120 of them. From then on, capacity comes back at 2 per second, and any call beyond what has refilled is answered with `429 Too Many Requests`. Those numbers define the read budget, which applies to the organization as a whole and covers every `GET` endpoint.